**Bringing Stripe revenue into a finished summary**

Suppose a weekly summary already holds figures from Amplitude and Mixpanel, and revenue numbers turn out to be needed too. Rebuilding the report is unnecessary. A follow-up request for MRR, new subscriptions and churn rate from Stripe is enough to have those values read from a new tab and added to what exists. Claude in Chrome, the browser extension for paid plan users, supports pulling in further data sources this way.